**MCP tool definitions as untrusted input**

Tool definitions are the names and descriptions of tools that a Model Context Protocol (MCP) server sends to the client at runtime. The model reads them as instructions, which makes them an injection surface. Reviewing a server at install time does not cover this surface, because the definitions are delivered while the server runs. Installing a server is therefore not the last trust decision you make about it, and its tool definitions should be handled as untrusted input.